To count how many users have imported their claude.ai history into Claude Desktop on 3P (Claude Desktop on a third-party provider), an admin can read it from telemetry. Devices must be on version 2.26454.0 or later, OpenTelemetry export must send data to your collector, and `otlpDesktopLogLevel` must be `info`. Every history import then produces a log event, and sign-in imports also record which organization the history came from. Look for the event named `desktop_claude_ai_import`.